**Giving Claude something to act on after a failed navigation**

A page load times out in the browser your application operates for a supported model such as `claude-opus-5-5`. Reporting only `Error: navigation failed` leaves the model with nothing it can use. A message naming the URL, the timeout and a likely cause is better, because the model reads the text and adapts:

```text
Error: Navigation to https://example.com/status timed out after 30 seconds. The page may be unavailable.
```

Specific wording of this kind belongs in the text content of every `is_error: true` result you return for the Claude API's browser use tool, `browser_toolset_20260801`.